A hobbyist game developer has a folder holding a few skills and commands that he wants to try as a Claude Code plugin tonight. He has been putting it off because he assumes he must first write a configuration file describing everything.

He can skip that step. The Claude Code plugin manifest, `.claude-plugin/plugin.json`, is optional. When it is absent, Claude Code loads whatever components it finds in the standard layout, meaning the default locations under the plugin root where directories such as `skills/` and `commands/` sit.

With no manifest to supply a name, the plugin's name comes from elsewhere. If the plugin has a marketplace entry, that entry provides the name. If he loads the folder with `--plugin-dir`, the directory name is used, so a folder called `level-tools` yields a plugin named `level-tools`.